Jonas is adding a class to the Anthropic C# SDK, and he would also like to give an existing public method one more parameter. The automated compatibility check raises no complaint, so he assumes the edit is safe.

The style notes in CLAUDE.md, the contributor guide of anthropics/anthropic-sdk-csharp, disagree. Changing an existing public signature is a breaking change even where `detect-breaking-changes` can't see it. An added overload usually isn't, which makes it his better option.

For the new class, types are `sealed` unless designed for inheritance and `internal` unless deliberately public. In `Anthropic`, `Anthropic.Bedrock` and `Anthropic.Mcp` he can still test an internal class, because those projects grant the test project `InternalsVisibleTo`. The guide says to add that grant to another project if it is needed.